Marcus maintains an open-source calendar library. A stranger copies the project into their own account, fixes a typo and opens a pull request. The security job fails, and Marcus suspects a misconfiguration.

This is the default behavior. The Claude Security GitHub Actions job fails for a pull request whose branch is in another repository, such as a fork. The plugin's CI guide calls these external branches.

The reason is who can open such a pull request. Its author needs no push rights to Marcus's repository, yet could steer the scan to run the branch's code and spend his model credential. Text in a pull request can steer the scan, and the scan can run the pull request's code.

Marcus's best route, according to the guide, is for a person with write access to read the change and open a pull request from a branch of his repository.